**What `MessageBatchResult::Succeeded` does and does not promise**

`MessageBatchResult::Succeeded(result)` in the Anthropic Rust SDK means a request in the Claude Message Batches API produced a message, available as `result.message`. It leaves open whether that message is a full answer, since it may have been refused or cut off. A second match on the stop reason settles the question: only `Some(StopReason::EndTurn)` marks the text as a finished reply.

```rust
use anthropic::types::messages::StopReason;

// inside the Succeeded(result) arm
match &result.message.stop_reason {
    Some(StopReason::EndTurn) => println!("[{id}] {}", result.message.text()),
    other => eprintln!("[{id}] Stopped: {other:?}"),
}
```